**`max_tokens` covers thinking plus reply on Claude Fable 5.1**

`max_tokens` acts as a single limit on everything Claude Fable 5.1 produces for one reply, with reasoning and drafting counted alongside the final text. When the limit is reached before the reply is complete, the response is cut off. For long-deliverable requests at `xhigh` or `max` effort, where thinking can run long, size `max_tokens` for the thinking and the reply together rather than for the reply length you expect.